Rafael, a plant geneticist, has three recurring annoyances. He retypes a paragraph about his project at the start of every AI chat, he skims journal alerts by hand each Friday, and he has no idea whether a newly released model is any better for his work.

The Claude Academy course AI Fluency for Scientists (beta) has learners build one thing for each of those problems:

- A workspace where Claude already knows their research, so they stop explaining it.
- An agent that finds the new papers in their field and reports to them every week.
- A five-task benchmark that shows whether a new model is better at their work.

Rafael would come out of the course holding all three, built around his own research.